Eyeing the leaderboard, a competitive intern hopes the assistant that installed everything will also write him a winning strategy and launch the game. In Agent Battle, the Claude Managed Agents workshop in anthropics/cwc-workshops where agents mine Minecraft diamonds, the `/cwc-setup` Claude Code command confines Claude to setup and sets four prohibitions.

Claude is told not to edit `my_agent.py`, the file holding the participant's agent configuration. It is told not to suggest what belongs in `AGENT["system"]`, and the reason given is short: "That's the workshop." It is also instructed not to run `python3 my_agent.py` for the participant, and to hand off after `▸ ready` instead. Finally, it must never echo the participant's `ANTHROPIC_API_KEY` value into the chat. The intern therefore writes his own system prompt and starts his own runs.